The TLS requirements for Zoom Apps, as listed in the Zoom plugin's security guide (anthropics/knowledge-work-plugins), start with HTTPS on all endpoints using TLS 1.2 at minimum. HTTP requests must redirect to HTTPS. The SSL certificate has to be valid, and a self-signed certificate will fail. For local development, the guide notes that ngrok provides HTTPS automatically.